**How to run the Code Modernization plugin headlessly with `claude -p`**

Code Modernization (`code-modernization` in the `claude-plugins-official` marketplace) is a Claude Code plugin for modernizing legacy code. It can be scripted in a headless session started with `claude -p`, provided the script accounts for how long steps run.

1. **Know which steps fan out.** On Claude Code builds with the Workflow tool, `extract-rules`, `harden`, `assess --portfolio`, `reimagine` and `uplift` are scripted multi-agent jobs that verify their findings adversarially. An older build falls back to plain subagents automatically.

2. **Lift the wait limit.** Long steps run as background workflows, and a headless session gives up waiting for background work after 10 minutes. Set this variable so that `extract-rules`, `harden` and the other fan-out steps can finish:

   ```
   CLAUDE_CODE_PRINT_BG_WAIT_CEILING_MS=0
   ```

3. **Answer approval gates.** When a step reaches its approval gate, resume the session with `--resume` and give the answer there. Note that `extract-rules`, which on Workflow-capable builds divides its work into shards by module, asks before a big run.

4. **Recover a stopped run.** With the Workflow tool available, a run that stopped can be resumed within the same session by its run ID. Agents that completed before the stop are replayed from the journal.

5. **Commit the results yourself.** None of the plugin's commands commits to your repository, so committing `analysis/` and `modernized/` is left to you. An uplift's working copy is given its own local history, which provides a diff that can be reviewed.